# Decision Guide: Which Skill 9 Output Fits the Moment?

This guide is for researchers who have completed the scientific-problem-selection meta-framework, Skill 9 in the bio-research plugin of Anthropic's knowledge-work-plugins repository. Beyond its core planning documents, the deliverable package contains three communication files and a reference library:

- `Presentation_3slides.pptx`
- `Summary_1page.pdf`
- `Elevator_Pitch.txt`
- `Key_Papers.pdf`, an annotated bibliography of 30-50 papers organized by Ideation, Technical, Impact and Pivots

**Are you meeting your thesis committee?** Present the 3-slide deck from Skill 8. Walk through the decision tree from Skill 5, discuss risk mitigation from Skill 2, and show parameter flexibility from Skill 4.

**Are you speaking at a lab meeting?** Use the elevator pitch from Skill 8 and show the updates to the Skill 5 decision tree. Discuss the latest adversity and how you responded, drawing on Skill 6. Ask the group for input on the parameter strategy from Skill 4.

**Are you reflecting on your own?** The framework's advice depends on the occasion:

- If a quarter has passed, review the Decision Tree (Skill 5) and update milestones.
- If you have had a setback, consult the Adversity Playbook (Skill 6).
- If you are stuck, use Problem Inversion (Skill 7).
- If a year has passed, carry out a full workflow review and consider new projects.

The decision tree appears in all three situations. A committee is walked through it, a lab meeting is shown its updates, and the researcher reviews it each quarter.